# Troubleshooting an MCP app widget in its iframe sandbox

A widget is the interactive component that an MCP app serves for a chat host to render in a sandboxed iframe. The restrictions below come from the `build-mcp-app` skill in Anthropic's `mcp-server-dev` plugin. In each fix, `app` is the widget's instance of the `App` class from `@modelcontextprotocol/ext-apps`, and CSP means the iframe's Content Security Policy.

**The widget renders blank.** Check for a CDN import such as `import { App } from "https://esm.sh/..."`. The iframe's CSP blocks the transitive dependency fetches, so the widget shows nothing. Put a placeholder in the HTML instead, and have the server replace it at startup with the contents of `@modelcontextprotocol/ext-apps/app-with-deps`:

```html
<script type="module">
/*__EXT_APPS_BUNDLE__*/
const { App } = globalThis.ExtApps;
</script>
```

**A link or popup does nothing.** The sandbox attribute blocks both `window.open` and `<a target="_blank">`, and a widget cannot open popups or navigate directly. All outbound navigation requires `app.openLink({url})`, which opens the URL in a new tab.

**A network request is blocked.** CSP stops widgets from calling arbitrary origins. Route the call through `app.callServerTool({name, arguments})`, which invokes another tool on the widget's own MCP server.

**Images fail to appear.** Remote images do not load reliably inside a widget. Inline them as `data:` URLs on the server side.

**The script cannot reach the surrounding page.** This is a fixed limit of widgets: they have no access to the host page's DOM, its cookies or its storage.